**Our Claude Managed Agents job runs overnight with nobody around. Can I hardcode "allow" for every tool call that pauses, so it never gets stuck?**

Don't. Deny when the run is unattended, and never answer `"allow"` to every paused call. A paused call is answered with a `user.tool_confirmation` event, in which `tool_use_id` is the `id` of the paused event and `result` is `"allow"` or `"deny"`. In the Python SDK:

```python
client.beta.sessions.events.send(
    session_id=session.id,
    events=[{
        "type": "user.tool_confirmation",
        "tool_use_id": event.id,
        "result": "allow" if approve(event) else "deny",
    }],
)
```

`approve()` is not an SDK function; you write it. It can ask a person or apply your own rule. For the overnight job, have it return `False`, so that each paused call still gets an answer and that answer is `"deny"`.